The `input_transformations` array reports which thinking blocks the Messages API removed from a Claude Sonnet 5.6 request. It sits at the top level of the response. Removal happens when the request sets `prefix_mismatch_behavior` to `"drop_block"` (a beta option behind the `thinking-binding-controls-2026-08-01` header) and a block fails the prefix check, which verifies that the system prompt, tools and messages before the block are unchanged. In Java and PHP the array is `inputTransformations`, and in C# and Go it is `InputTransformations`.